**Seeing which tool calls Claude Code allowed or refused**

Telemetry can show when Claude Code accepts or rejects a tool call, but a count of rejections won't be complete. When a `Read` or `Edit` deny rule refuses a Read, Write or Edit call, the refusal takes effect, yet in most cases no event is sent. For the permission decisions that are reported, the tool appears in `tool_name` and the outcome in `decision`, as `"accept"` or `"reject"`. The OpenTelemetry event carrying them is `claude_code.tool_decision`.